**Finding join request events in the Claude compliance activity feed**

When a user asks to join an organization, the Compliance API feed at `GET /v1/compliance/activities` logs the event as `org_join_request_created`. What happens to such requests appears under other types. A request that was approved instantly shows up as `org_join_request_instant_approved`. An admin's dismissal of a join request is logged as `org_join_request_dismissed`, while a bulk dismissal by an admin has its own type, `org_join_requests_bulk_dismissed`. A search for every dismissal by an admin therefore needs both of those dismissal types.